A research assistant at a geology department built a Python Agent SDK helper that summarizes scanned field reports. Short reports work, yet a 500 KB PDF crashes it with `CLIJSONDecodeError`. He is puzzled, because the default message limit, `max_buffer_size`, is 1,048,576 characters and his file looks far smaller than that.

The explanation is duplication. When Claude reads a whole PDF with the Read tool, the tool result holds the file's base64 encoding twice, so a PDF of about 393 KB or more can reach the default limit. A tool result with a screenshot also holds the base64 twice, whether it comes from Read or from an MCP tool.

Raising the limit solves it:

```python
options = ClaudeAgentOptions(max_buffer_size=64 * 1024 * 1024)
```

That value covers a screenshot and a whole PDF up to Read's 20 MB limit.